Step 5, "Verify", of the `/add-commerce-flow` command in the commerce-builder plugin (anthropics/commerce-agents) makes three checks after a flow is added. The skill index in the static prompt lists the flow, seen in `SkillRegistry.names` or the port's equivalent. The linter, and the type checker when the project has one, pass on the changed backend and, on a ported project, on the registry and executor too. The eval cases load in the project's harness, or at least parse as JSON.